Each term, Marcus, a school district's telecom coordinator, swaps which calling plan is attached to the staff rooms set up as Zoom Phone common areas. He wants to automate taking the old plan off and putting the new one on.

For the permission strings, called granular OAuth scopes, he can turn to the granular scopes reference in the partner-built Zoom plugin of the anthropics/knowledge-work-plugins repository. According to that reference, "Assign calling plans to a common area" uses `phone:write:common_area_calling_plan:admin` or `phone:write:common_area_calling_plan:master`. "Unassign a calling plan from the common area" uses `phone:delete:common_area_calling_plan:admin` or `phone:delete:common_area_calling_plan:master`.

Assigning carries the `write` action and unassigning carries the `delete` action, so a swap touches both. Marcus's app lists the two `common_area_calling_plan` scopes, each in its `:admin` or `:master` variant.